A `400` or `422` from the proxy in `ANTHROPIC_BASE_URL`, followed by the same model call sent a second time, can be normal for a self-hosted Claude Managed Agents server on the `anthropic` provider. The first call asked for server-side fallback through a `fallbacks` field and the beta header `anthropic-beta: server-side-fallback-2026-07-01`, the proxy rejected one of them, and the server retried without either. Whether calls ask for fallback at all is set by `inference.model_fallback` (`CMA_INFERENCE__MODEL_FALLBACK`), which defaults to `true` and applies to no other provider.